An administrator who wants webhooks on Claude Platform on AWS to be unchangeable might deny `Create*`, `Update*` and `Delete*` in the `aws-external-anthropic` namespace. That AWS IAM policy has a gap: `POST /v1/webhooks/{id}/regenerate_signing_secret` is not blocked, because its action, `RotateWebhookSecret`, fits none of those patterns. The gap closes once `RotateWebhookSecret` is denied together with `DeleteWebhook`, `UpdateWebhook` and `CreateWebhook`, which accounts for all write routes under `/v1/webhooks`.